To tell the hillclimb eval report what each example is graded on, you list one object per criterion in the `metrics` array of a hillclimb/v2 `state.json`. Each needs an identifier, because scores in `scores{}` are keyed by it. That object is a `Metric`, shaped `{ id, label?, kind, scale?, better? }`, and the mandatory identifier is its `id` field.

```json
{ "id": "correct", "kind": "binary" }
```